**Q: Women and minorities: what does the NIH/FDA protocol template in Anthropic's Clinical Trial Protocol skill expect for their enrollment?**

Under Section 5.5, "Strategies for Recruitment and Retention," the template asks for the specific strategies you will use to recruit and retain historically under-represented populations. It gives two purposes: meeting the target sample size, and conforming with the NIH Policy on Inclusion of Women and Minorities as Participants in Research Involving Human Subjects. The protocol should include the number of women and minorities expected to be recruited. On the rare occasions when women and/or minorities will not be recruited, the protocol should provide a justification instead.